**We just added a new child organization. My parent key automatically sees its Access Transparency log now, correct?**

Only if that child is enrolled. A parent-organization key reads the Access Transparency transparency log of enrolled child organizations, so sitting under the parent is not enough. Once the child is enrolled, name it in your Compliance API requests by passing `organization_id`.

Timing matters too. An organization's log is created when the first Access Transparency event is recorded for it after Access Transparency is enabled, and every transparency log endpoint returns `404` until then. A `404` for a newly enabled child can therefore be expected. The transparency log is in beta, so its endpoints and response shapes can change, and Access Transparency itself is available to eligible customers.